A lab-scheduling app moved its TypeScript client from the simple streaming example to the Claude Managed Agents reference custom tool loop, Anthropic's sturdier example for tools that the client runs. The developer copied over two old functions unchanged: one executes a long instrument-availability search, and the other asks a scientist for approval. Neither has any way to be told to quit.

In the reference loop, both developer-written functions receive an `AbortSignal` as a third argument. The loop calls them like this, where `call` is the tool call event:

```typescript
const approved = await approvedByUser(call.name, call.input, signal);
```

```typescript
text = await callTool(call.name, call.input, signal);
```

Each function should stop when the signal aborts. For this app, `callTool` abandons the search and `approvedByUser` closes its prompt. The simple loop's versions took only `name` and `input`. The reference loop runs on `@anthropic-ai/sdk` 1.19.0 or later.